**Two ways a TypeScript query ends up aborted**

An async prompt generator that throws aborts a query in the TypeScript Claude Agent SDK, and so does a call to `abort()` on the `AbortController` supplied through the `abortController` option. In both situations the failure shows up in the `for await` loop that iterates over `query()`. The text is either `Operation aborted` or `Claude Code process aborted by user`, so the phrase "by user" can appear even when the generator was at fault. The thrown error is an `AbortError`.